Both a tunnel client that can't connect and a tunnel that has reached capacity must be checked for one particular stall in a Claude Enterprise MCP tunnel's Helm rollout. The `doctor` command diagnoses the connection, but it passes at capacity, so the second check stands on its own. The pod state that calls for this pair is `Running` and not Ready.